A wedding-planning app has a couple who chat with its agent about venues on Sunday, go quiet, then return to the same session on Tuesday to rework the guest list. The session was reviewed automatically on Monday. The app's developer worries that Tuesday's additions will never be looked at and considers forcing a new session for each visit.

That workaround isn't needed with risk detection in self-hosted Claude Managed Agents. Its daily check reviews two kinds of session: new ones, and ones that changed since the last check. Tuesday's activity makes the session a changed one, which places it within the next daily check.

The repeat review has a cost, since each review calls Claude Haiku 5.5 and the server's inference provider bills for the call. Checks also stop at a daily spend limit of $2,000 USD at list prices.